A network that needs MCP traffic encrypted beyond the proxy of a Claude Enterprise MCP tunnel has to arrange that in its routes, the paths along which the proxy forwards requests to MCP servers. The tunnel's TLS session covers only Anthropic to the proxy, and the next hop is unencrypted when a route uses `http://`. To encrypt it, configure a certificate authority (CA) setting in the proxy settings and use `https://` routes.